**Done** is the button that finishes adding a customer-managed encryption key (CMEK) on Claude Enterprise. After you paste the AWS KMS key ARN and click **Add** in claude.ai, a check runs that can take up to 30 seconds. Click **Done** when **Encryption key configured.** appears. If you get **The encryption key couldn't be added.** instead, find the cause and retry. A key that was added can't be removed or replaced.